For large events, a catering company's coordinating agent delegates menu costing and supplier checks to helper agents that were defined months ago. The developer wants slow supplier lookups to stop blocking the conversation and wonders whether each helper needs its own switch.

One setting is enough. In Claude Managed Agents (beta, header `managed-agents-2026-04-01`), async tools let agents keep working while tool calls run. Setting `async_tools` to `{"type": "enabled"}` at session creation covers the primary thread, the subagents and the threads of workflow runs.

The model requirement is just as wide. The session's own agent needs a model that supports async tools, and so does every predefined agent that it lists for subagents or workflows. Before creating the session, the developer should check the model on the costing and supplier agents as well as on the coordinator.